**Q: I mount one `~/.claude` into several containers. `claude agents --json` sometimes omits a session that I know is running. Why?**

Sharing the directory is a known cause. Claude Code keeps small files for each running session in `~/.claude/sessions/`, including one it uses to detect concurrent sessions and crashes. Each file is removed when its session exits, and a later session can clear leftovers from a crash when it starts.

The limitation is that these files don't let Claude Code tell whether a session on another machine or in another container is running. So when several machines or containers share one `~/.claude`, a live session can be missing from the output of:

```bash
claude agents --json
```